The engineering lead at a freight-tracking company is filling in a yearly roadmap. The company's shipment-summary service runs on Claude Sonnet 4.6, and he needs to know how long he can count on that model before assigning people to replace it.

Anthropic released Claude Sonnet 4.6 (`claude-sonnet-4-6`) on February 17, 2026, and its retirement will come not sooner than February 17, 2027. That second date is an earliest possible retirement, not an announced shutdown day, so the roadmap should treat it as the end of the committed period.

A cautious plan finishes the move before February 17, 2027. The model's status is "Active (legacy)", and the migration target Anthropic suggests is Claude Sonnet 5.6. The Model deprecations page of the Claude Platform docs lists lifecycle status and retirement commitments for every Claude model.